Halfway through reconciling a month of invoices, an accounting agent on the Claude API stops with no room left to work. Its developer is puzzled, because the user typed only two sentences.

User messages are not the only thing that fills the context window, the space that holds everything Claude reads in a request. On Claude Platform, tool definitions take up that space, and so do the `tool_result` blocks that carry each tool's output and pile up turn after turn. A long-running agent with many tools or many turns can use all of its available context before the task is complete.

The developer's first step is to see which part is larger: the tool schemas sent upfront, or the accumulated invoice lookups. Tool search addresses upfront definitions, while context editing addresses old results in the history.